**I'm thinking about trying the Productised plugin for Claude, but I assumed it only builds things and I'd have to sort out hosting and check results somewhere else. Is that right?**

No, at least not according to its Claude marketplace listing. Productised says you can review submissions, surface your hottest leads and track analytics, "all from your Claude conversation." So the follow-up work after publishing is meant to happen inside Claude as well. The listing addresses hosting directly too: it states that custom branding, hosting and domains are included. These are the listing's claims about the plugin, alongside its main promise of creating, editing and managing AI-powered lead magnets and outcomes from Claude.